**Q: I thought Claude Desktop only checked policy when a session starts. Why did the warning pop up halfway through my Code session, and later say things were fine?**

The check runs each time Claude Desktop starts Claude Code on the device, but newer versions don't stop there. If Claude Code answers that it doesn't apply the policy values Claude Desktop sent, Claude Desktop 19.56994.0 or later checks again after each turn. The message beginning `Your organization's policy isn't fully applied on this computer` can therefore appear later in a session. Once no limit from the policy is missing, a session that showed the message adds "Your organization's policy applies on this computer again."